Amara runs a language-practice bot on the Claude API. To keep requests lean, she checks the history after every turn and plans to have it condensed whenever it passes 20,000 tokens.

The checking can go. Native compaction in the Claude API, the `compact_20260112` context edit (beta `compact-2026-01-12`), summarizes the conversation automatically once the context reaches a token threshold that the developer sets. Her chosen number does not fit, though: the minimum threshold is 50K tokens, so 20,000 is below what the edit allows. The earliest trigger she can configure in Python is:

```python
betas=["compact-2026-01-12"],
context_management={
    "edits": [
        {
            "type": "compact_20260112",
            "trigger": {"type": "input_tokens", "value": 50_000},
        }
    ]
},
```

Higher values let more history accumulate before the summary replaces it. Each time compaction fires, the summarizer model runs, which costs inference.